# Decision guide: estimate, firm quote or re-derivation

This guide covers three situations in the quote-build skill of the Claude for Manufacturing plugin, found in anthropics/claude-plugins-official.

**Is the line path A?** Check three fields. Any one of these is sufficient:

1. The intake form line has `geometry_path` set to `A`.
2. The line's geometry estimate has `geometry_path` set to `A`.
3. The geometry estimate has `origin` set to `built_from_text`.

Path A means that the part was described in text specifications and no drawing exists for the quote. All dimensions came from text and no tolerance came from a drawing, which makes the price a rough order of magnitude (ROM). The internal sheet and the customer document each state this, with different wording, and the price is never a firm quote.

**Can the estimator send it?** Yes, in one form. At Gate 4 the estimator may release a path A line as a budgetary estimate.

**Can the estimator make it firm?** No. A release does not convert it, an override does not convert it, and neither does a yes at Gate 3, where the estimator confirms the operation list. When asked to make the conversion, Claude is told by the skill to answer in one line that a firm quote needs a drawing. The drawing then goes back to step 7 of the `rfq-to-quote` skill as path C2.

**Has a price counter come in?** The skill handles it from the operation record, the per-operation data on hours, sources and quantity breaks that is stored with the quote. The counter re-derives from that record and never reopens CAD.